# Briefing: The Cobrowse SDK starter guide in the Zoom plugin

The Zoom plugin is a Claude plugin for planning, building and debugging Zoom integrations. It lives under `partner-built/zoom-plugin` in Anthropic's `knowledge-work-plugins` repository on GitHub. One of its skills, `cobrowse-sdk`, carries a reference titled "Cobrowse SDK - Get Started", which explains how to set up collaborative browsing (cobrowsing) on a website. The walkthrough covers customer-initiated sessions, meaning the customer on the website starts the session and an agent joins it.

## What must be in place first

Three prerequisites are listed for the integration:

1. SDK Universal Credit on the Zoom account.
2. An SDK Key and an SDK Secret.
3. A token server that generates JWTs (JSON Web Tokens, the signed tokens that the SDK is given).

## The order of work

The integration proceeds in four steps. A developer first gets SDK credentials, then sets up the token server, then integrates the customer SDK into the website, and finally sets up the agent view.

## Where the credentials come from

The first step supplies the second prerequisite. In Zoom Workplace, the developer goes to **Advanced** → **Zoom CPaaS** → **Manage** and clicks **Build App**. The **SDK Key** and **SDK Secret** are located from there. Both values are used in the second step, where the token server builds and signs JWTs.

For Zoom's own documentation, the reference points to https://developers.zoom.us/docs/cobrowse-sdk/get-started/.